**Writing `yes`, `ON` or `1` in a Claude Code `SKILL.md`**

Values such as `yes`, `no`, `on`, `off`, `1` and `0` are valid alternatives to `true` and `false` in a Claude Code skill's frontmatter, and letter case makes no difference, so `Yes` and `OFF` are accepted as well. That gives eight spellings in total. They apply to the frontmatter's boolean fields, for example `disable-model-invocation` and `user-invocable`.

```yaml
---
disable-model-invocation: ON
---
```